`stop_reason` controls the loop for the Claude API bash tool: while it equals `tool_use`, run the command and send back the result. The follow-up request continues the same conversation, places the `tool_result` in a `user` message after the assistant's `tool_use` message, and keeps the tool in `tools`. In Python:

```python
response = client.messages.create(
    model="claude-opus-5-6",
    max_tokens=1024,
    tools=[{"type": "bash_20250124", "name": "bash"}],
    messages=[
        {"role": "user", "content": "List all Python files in the current directory."},
        {
            "role": "assistant",
            "content": [
                {
                    "type": "tool_use",
                    "id": "toolu_01A09q90qw90lq917835lq9",
                    "name": "bash",
                    "input": {"command": "ls *.py"},
                }
            ],
        },
        {
            "role": "user",
            "content": [
                {
                    "type": "tool_result",
                    "tool_use_id": "toolu_01A09q90qw90lq917835lq9",
                    "content": "analysis.py\nprocess_data.py\n",
                }
            ],
        },
    ],
)
```

Claude next requests another command in that session or finishes its answer.